**Advisor tool model list for Claude Models on Google Cloud (Anthropic managed)**

The advisor tool (beta, Messages API) lets an executor model get mid-generation guidance from a higher-intelligence advisor model. On Claude Models on Google Cloud (Anthropic managed), it supports 18 models:

- Claude Fable 5.2, 5.1 and 5
- Claude Mythos 5.2, 5.1 and 5
- Claude Opus 5.6, 5.5, 5, 4.8, 4.7 and 4.6
- Claude Sonnet 5.6, 5.5, 5 and 4.6
- Claude Haiku 5.5 and 4.5

Claude Mythos Preview is absent from this list.